# Worked example: one labor line, four situations

Claude for Manufacturing, an Anthropic plugin for plant work, tells its skills to find a rate in a fixed order: the `MFG_*` environment variable first, then a confirmed rate in the plant's rates file, then a placeholder in that file, and finally, with nothing available, a blocked line. Consider the labor line of a quote under each outcome, using the plugin's sample entries.

**Case A: `MFG_LABOR_RATE` is set, and the profile also holds a labor rate.** The variable prices the job. The skill checks it by name without printing it. The profile's figure is not used and appears nowhere, not even on the internal cost sheet as a comparison, because two numbers for one rate invite someone to choose the other. The skill says only: *"labor rate from `MFG_LABOR_RATE`; the plant profile also holds one"*.

**Case B: no variable, and the entry reads** `confirmed 71.00/hr - given by Pat Doyle, 2026-10-02`. The job is priced at 71.00/hr with no label.

**Case C: no variable, and the entry reads** `placeholder 62.00/hr - assumed from the FY25 budget, not confirmed`. The job is priced at 62.00/hr and labelled "placeholder rate — not confirmed".

**Case D: the entry reads** `not set - see gaps`. The labor line is blocked.

These cases match the four states in which a rate can be, exactly one at a time: set in environment, confirmed in profile, placeholder and not set. The `### Commercial rates` section of the profile records the state.

For the priced cases, the internal artifact shows where the rate came from next to its value, so that an estimator can see the route: `MFG_LABOR_RATE` in case A, *plant profile (confirmed)* in case B and *plant profile (placeholder)* in case C.